# Incident review: validation passed while one workspace stayed broken

This illustrative review follows a team whose three Claude API workspaces (the default one, staging and batch) share a customer-managed encryption key (CMEK) held in an AWS key management service (KMS). The team subscribes to key events through organization webhooks, which are in beta.

**Detection.** An edit to the key policy removed Anthropic's access. Every workspace was receiving about one Messages API request a minute, and at that rate `external_key.failed` usually lands within 30 minutes, sometimes while requests are still succeeding. Quieter workspaces make it slower. The members who can manage encryption keys also got the email that Anthropic usually sends on a failure or recovery. It named two workspaces.

**First mistake.** The responder treated the email as the full impact list. It names workspaces that the KMS refused recently and might leave some out.

**Second mistake.** After a policy repair, `POST /v1/organizations/external_keys/{external_key_id}/validate` returned `success`, and the responder stood down. Validation tests at most one workspace. The repaired policy listed workspaces and omitted batch.

**What found it.** A colleague listed workspaces with `include_default=true`, matched the key's ID against `external_key_id`, and sent a Messages API request in each match using an API key able to act there. Batch returned an error.

**Reading the error.** Either `cmek_key_disabled` or `cmek_key_network_blocked` shows the KMS refusing Anthropic, whereas `cmek_key_unreachable` shows that Anthropic can't reach the KMS. Errors can linger a few minutes past a fix, so the team retested after adding batch to the policy.

**Also recorded.** A validation `failure` whose `error` says to try again is followed and revalidated, and other messages go to CMEK troubleshooting. With steady traffic, `external_key.recovered` arrives about 30 minutes after the key works again.